**Where do I change what a group can do in Claude Enterprise?**

Go to Organization settings. That is where most of the administrative controls for Claude Enterprise live: groups and roles, connectors, governance, spend, and visibility. Whenever the change is about what a group is permitted to do, Organization settings is the place to make it.

Changing who belongs to the group is a different job. If your groups sync from an identity provider such as Okta or Microsoft Entra ID, membership is edited there. API keys and developer access are also handled elsewhere, in Claude Console.